A communications director wants two things from AI-drafted copy: tight adherence to the house style, and a note on every draft saying how the style was applied. He pasted the style rules into the chat and wonders whether saved preferences still count.

They do. The brand-voice-enforcement skill in Tribe AI's Brand Voice plugin for Claude Cowork reads enforcement settings from `.claude/brand-voice.local.md`, even when the guidelines themselves came from another source. The file holds two settings:

- `strictness`: strict | balanced | flexible
- `always-explain`: whether to always explain brand choices

The director would choose strict for `strictness` and set `always-explain` to true. When `always-explain` is true, the skill tells Claude to include brand application notes with every response. Because the settings file is read separately from the guidelines, pasting guidelines into the chat does not bypass it.